The `thread` field turns an ordinary `POST /v1/messages` call into part of a message thread, a beta Messages API feature that keeps a conversation on the server briefly so later requests carry only new messages. The SDK thread helper is optional. You can call the SDK's normal create method, such as Python's `client.beta.messages.create`, list the beta in `betas`, and include `thread` on each request of the thread. With cURL, the beta goes in the `anthropic-beta` header.

```python
reply = client.beta.messages.create(
    model="claude-opus-5-6", max_tokens=16000,
    messages=[{"role": "user", "content": "Hi!"}],
    thread={"type": "create"},
    betas=["message-threads-2026-08-12"],
)
```